**Configuration profile setup for a sandboxed agent, in four steps**

A configuration profile lets the Anthropic SDK, Claude Code, or the Claude Agent SDK read a Linked billing customer's access token from a credentials file. Preparing an agent sandbox this way takes four steps:

1. Add a profile whose authentication type is `user_oauth`.
2. Write the access token to the profile's credentials file.
3. Point the client at the profile.
4. Remove every other credential from the sandbox.

Linked billing is part of Claude Platform OAuth, a Beta Service.